**When an agent needs no credential at all**

A support agent that reads a ticket, looks up an order and drafts a reply can work without any key for the order API, provided your application holds that key and performs the lookup. Where an agent on Claude Managed Agents (beta) does need a secret, the system prompt, the agent definition and messages are all wrong places for it. Store it in a vault, then supply the vault's ID at session or deployment creation through `vault_ids`.